JSON Schema draft 2020-12 is the version required for the tool schemas of the documents server in the anthropics/healthcare plugin, according to the contracts `verify` skill. The skill explains that the API validates those schemas at the moment an agent spawns. A bad schema consequently surfaces as the message "agent terminated early: input_schema is invalid". It never appears as a server error, and a plain `tools/list` call never reveals it either.